**Token accounting with `BetaAutoResumeMiddleware` in Ruby: is `usage` for the last request or the total?**

It is the total of the turn. `BetaAutoResumeMiddleware`, a beta feature of the Anthropic Ruby SDK, may send several requests to finish a turn that stopped early, and `usage` on the result covers the turn, so you don't add up the requests yourself.

There is an exception when more than one model served the turn. In that case `usage` covers only the last model, while `usage.iterations` covers all of them. Code that tracks consumption should read `usage.iterations` whenever several models may be involved.